A QA lead at a ticketing company is asked to approve a change that makes seat maps draw faster, and she worries about malformed data reaching the screen. The seat map is a presentation tool, a UI component the model calls with typed arguments. The change sets `eager_input_streaming: true` on its tool definition, which yields a token-level stream but skips server-side buffering and the schema guarantee that comes with it.

Anthropic's "A guide to the anatomy of effective commerce agents" (September 2, 2026) offers evidence and a precaution. In Anthropic's evals, schema violations were very rare on Claude Sonnet-class models and up. Rare does not mean absent, so the guide still advises wrapping the call in a retry for the cases where a violation slips through. She can make that retry a condition of approval.